The string `compact-2026-09-04` names the one beta header that compaction and preserved thinking requires. The feature, in beta on select Claude models, has the API summarize older messages while thinking blocks in the turns kept afterward can stay valid. In this Python SDK example, `history` holds a conversation and its first two messages are compacted on Claude Fable 5.1:

```python
import anthropic

client = anthropic.Anthropic()

summary = client.beta.messages.create(
    model="claude-fable-5-1",
    max_tokens=16000,
    betas=["compact-2026-09-04"],
    thinking={"type": "adaptive"},
    messages=history[:2],
    compaction={"type": "summarize"},
)
```

Setting `prefix_mismatch_behavior` needs a second header, `thinking-binding-controls-2026-08-01`, in addition.